# Test plan: checking a Managed Agents webhook receiver in staging

This plan exercises an endpoint subscribed to the vault, credential, agent and environment webhooks of Claude Managed Agents (beta). Each case performs one action and compares the deliveries with the expected result.

| Case | Action | Expected webhooks |
| --- | --- | --- |
| 1 | Archive a vault holding three credentials | One `vault.archived`, three `vault_credential.archived` |
| 2 | Delete a vault holding two credentials | One `vault.deleted`, two `vault_credential.deleted` |
| 3 | Update an environment without changing any field | None |
| 4 | Archive an environment a second time | None |
| 5 | Delete an environment that is already archived | One `environment.deleted` |
| 6 | Update an agent without publishing a new version | No `agent.updated` |
| 7 | Let an environment's work items progress | None |

**Assertion on fetching.** Deliveries contain only the event `type` and `id`, which keeps them small and stops retries from carrying outdated data. In case 1 the handler should therefore issue a `GET` for any object whose details it needs. In cases 2 and 5 it should issue none, because a deleted object can no longer be retrieved. This Python helper encodes the rule:

```python
FINAL = {
    "session.deleted", "agent.deleted", "deployment.deleted",
    "environment.deleted", "vault.deleted", "vault_credential.deleted",
}

def should_fetch(event_type: str) -> bool:
    return event_type not in FINAL
```

**An extra unit test.** Feed the handler a `vault_credential.refresh_failed` event type and confirm that it raises a notice. In production this event means that an `mcp_oauth` credential cannot be refreshed, either because its refresh token is invalid or because the OAuth server returned an irrecoverable error.